**Q: How would I write down, as data, what a PDF-handling Agent Skill is supposed to accomplish?**

Use a JSON evaluation with a simple testing rubric:

```json
{
  "skills": ["pdf-processing"],
  "query": "Extract all text from this PDF file and save it to output.txt",
  "files": ["test-files/document.pdf"],
  "expected_behavior": [
    "Successfully reads the PDF file using an appropriate PDF processing library or command-line tool",
    "Extracts text content from all pages in the document without missing any pages",
    "Saves the extracted text to a file named output.txt in a clear, readable format"
  ]
}
```

Here `skills` names the Skill, `query` holds the request, `files` points to the test document, and `expected_behavior` lists the rubric statements describing what Claude should do. There is not currently a built-in way to run these evaluations, though you can create your own evaluation system for them.